**What `/claude-api migrate` asks Claude Code to do**

`/claude-api`, entered in Claude Code with a migration request after it, has Claude Code move a project's code to a newer Claude model. The request suggested for users of Claude Models on Google Cloud (Google managed) targets the most recent Opus model:

```text
/claude-api migrate this project to the latest Claude Opus model
```

The line is typed into Claude Code, and Claude Code then carries out the migration.